A startup's CTO likes the idea of managing Claude Desktop settings from a browser and plans to have the app send its requests straight to Anthropic's Claude API, which the team already uses for its product.

That combination doesn't work. The Enterprise Admin Console is the Anthropic-hosted site for managing Claude Desktop 3P, in which the app sends every model request to the organization's inference provider, and the Claude API is not available as that provider with the console.

To use the console, he needs another connection. The **Connection** page has base URL fields for a gateway, Bedrock, and Vertex AI. Claude Platform on AWS and Claude Models on Google Cloud (Anthropic managed) are also possible, and both require Claude Desktop 19.9903.0 or later.